**Q: I've got the ID of one of our service accounts. How do I pull up just that one through the Claude API?**

Send a GET request to `/v1/organizations/service_accounts/{service_account_id}`, putting the ID in place of the placeholder. This is the Claude API's Get Service Account endpoint, listed among the beta organization endpoints, and it retrieves a single service account by its ID. A service account is a named non-human identity in your organization, and its ID looks like `svac_01SDCCSbTxrXDpWc1phhtcfK`. With that ID, the full URL is:

```
https://api.anthropic.com/v1/organizations/service_accounts/svac_01SDCCSbTxrXDpWc1phhtcfK
```

Authenticate with an OAuth access token that has the `org:admin` scope, because this endpoint does not accept Admin API keys.